A second-year analyst at a boutique advisory firm has a first meeting with a prospective client coming up. She needs peer valuations, past deal data, a buyout analysis and a presentation in her firm's branding, and she wants one tool that covers the whole path instead of four separate ones.

Pitch Agent, a plugin listed on the Claude marketplace at claude.com/marketplace/plugins/pitch-agent, is aimed at that chain of work. Its listing sums it up as "Comps, precedents, LBO to a branded pitch deck, end to end." Comps are comparable company analyses, precedents are earlier transactions used as reference points, and LBO stands for leveraged buyout. By the listing's account, the plugin starts with those analyses and finishes with the branded deck. She can add it from the listing page, which has an "Add to Claude" link.